**Q: I added `sha256` values to the skills that our bootstrap endpoint returns to the Claude for Microsoft 365 add-in. Now I see both `sha256_mismatch` and `sha256_malformed` in our logs. What's the difference?**

Both are `reason` values in the `Bootstrap skill failed to load` warning record that the add-in sends to your OpenTelemetry collector. `sha256_malformed` concerns the hash itself: the entry's `sha256` is not 64 hexadecimal characters. `sha256_mismatch` concerns the file: it does not match the entry's `sha256`. The file in that comparison is either the one downloaded from the entry's `url` or the decoded bytes of its inline `content`. Fix the format of the hash in the first case. In the second, update `sha256` to the SHA-256 of the current file.